Before each removal, a city library system's admin tool shows a preview headed "These sessions will be deleted," filled from whatever the API lists under the claude.ai project. For a summer reading project that was upgraded from a classic project, that heading promises too much.

The tool uses the Compliance API, open to Claude Enterprise organizations, and calls Delete project with the `delete:compliance_user_data` scope. After an upgrade, the project belongs to the new projects experience. Sessions from before the upgrade are listed under the new project up to the moment of the delete, yet they can remain after it. Being listed under the project shows no more than that, and some of the project's other remote sessions can remain as well.

A more accurate heading is "Sessions currently listed under this project," with a note that sessions older than the upgrade may survive.